**Replacing a three-strikes rule**

In a landscaping company's search tool, a text document from a Claude project counts as deleted after three failed fetches on three different days. Stale results stay visible in the meantime, and the developer wants an answer on the first failure.

The Claude Compliance API can give one with a single extra call. After the 404 `No project document found with the provided id.`, the tool lists the current attachments of the project that held the document:

```text
GET /v1/compliance/apps/projects/{project_id}/attachments
```

If the document's `claude_proj_doc_...` ID is missing from the list, the document was deleted and can leave the search index right away. The call takes the project ID, so the tool should store that ID beside each document ID. This conclusion is for text project documents; a project file gets a new ID on each save.